**Where should the cleanup call go for a Claude stream?**

*Style question from a code review. One of us closes the stream at the bottom of the function, and another says that accumulating code can skip closing entirely. We're on the Claude API Go SDK.*

Put `defer stream.Close()` on the line directly after the one that creates the stream. The documented patterns for `client.Messages.NewStreaming` both do this, the one that prints text deltas as well as the one that accumulates events into an `anthropic.Message`, so accumulation is no exception.

```go
stream := client.Messages.NewStreaming(ctx, params)
defer stream.Close()
message := anthropic.Message{}
for stream.Next() {
    if err := message.Accumulate(stream.Current()); err != nil { log.Fatal(err) }
}
if err := stream.Err(); err != nil { log.Fatal(err) }
```

If you swap the accumulation for a loop body that prints text, the first two lines stay the same.